**How do I add config.json to the .vcxproj for my Zoom Windows Meeting SDK bot?**

Follow the entry given by the `zoom-meeting-sdk-windows` skill in the partner-built Zoom plugin (Anthropic's knowledge-work-plugins repository). It includes `config.json` in the `.vcxproj`, the Visual Studio C++ project file, as a `<None>` item with `CopyToOutputDirectory` set to `PreserveNewest`:

```xml
<ItemGroup>
  <None Include="config.json">
    <CopyToOutputDirectory>PreserveNewest</CopyToOutputDirectory>
  </None>
</ItemGroup>
```

The file contains `sdk_jwt`, `meeting_number` and `passcode`. This entry is the first of the skill's requirements for `config.json`; the skill also has you place it in a "Config" filter in `.vcxproj.filters`.